**When Claude follows one sample too closely**

A prompt with just one sample message and reply can lead Claude to imitate that sample more closely than you intended. If you're building a prompt on Claude Platform to get a certain format and tone, give Claude a small set of samples instead of a lone one. The number to aim for is three to five examples, which is the range recommended in Anthropic's prompting guide.